Priya, a freelance developer, is registering a Zoom app for a client and has to decide which permissions it should request. She wants one list that shows each permission next to the API calls it goes with.

The Zoom plugin in Anthropic's knowledge-work-plugins GitHub repository has such a list. The plugin lives at `partner-built/zoom-plugin`, and the file inside it is `skills/oauth/references/classic-scopes.md`. It covers Zoom's classic OAuth scopes, the named permissions an app requests, grouped by category such as Account, Billing and Calendar. Every scope has a short description and a list of "Associated APIs", so Priya can find the call she plans to make and read off the scope above it. The file credits https://developers.zoom.us/docs/integrations/oauth-scopes/ as the page its contents come from.